**Q: oncall-kit incident states: how many, and which count as open?**

Four. Under the lifecycle rules of anthropics/oncall-kit, `active` and `stale` are open states, while `mitigated` and `resolved` are closed. The full rules are in `templates/ONCALL.md`. In the fictional webshop example, humans move every state. That example also fixed two time windows during the Interview phase of setup: a stale nudge after 24h of quiet, which requires three-leg evidence, and a handoff "zombie list" at 72h. Those two durations are the made-up shop's own settings, chosen for illustration.